**The full eval of our Claude app finished. The projected cost is still in our planning notes. Leave it there for reference?**

Overwrite it. Once the full run completes, the measured cost replaces the projected figure in every place you wrote it down. A related rule covers the period before a run: an approved estimate is bound to the case count and rep count in its formula, `N cases × R reps × $C`, where $C is the per-case cost from the pilot. Those exact counts are what gets run. If you decide on more cases, fewer cases or a different number of repetitions, present a new estimate for approval before starting.